**`./workshop reset` in the Agent SDK workshop**

`./workshop reset` clears the memories that the guided demo's agent has saved. The agent, built with the Claude Agent SDK for Python, keeps notes such as user preferences in `memory_store.json`, where they persist through terminal restarts. After a reset, the next run starts without those notes, so the agent has forgotten them. Deleting `memory_store.json` by hand also resets the store.

```bash
./workshop reset
./workshop demo
```